**Approval mode in Claude Cowork**

The approval mode is the Claude Cowork setting that controls when Claude asks you before taking an action, such as using a connector. On accounts where **Chat** and **Cowork** appear as separate options in the message box, you select the mode from the picker below that box. Hovering over a mode in the menu displays the text describing it. The three modes are **Manually approve**, **Automatically approve**, and **Skip all approvals**.